An administrator who wants to see how much each connector, such as "atlassian" or "github", is used across an organization needs a per-connector usage report. The Claude API provides one for Claude Enterprise organizations whose API key carries `read:analytics`. It covers a given day or a range of days, lists connectors by name by default, and hands back a `next_page` cursor for fetching further results. That report is the beta Get Connector Usage endpoint, called as `GET /v1/organizations/analytics/connectors`.